Students using a language-tutoring chat see Claude's reply appear word by word. Now and then the text stops halfway and the page waits, even though the PHP backend has a timeout configured on its Guzzle HTTP client.

With `createStream()`, the streaming method of the Claude API PHP SDK, that timeout covers only the wait until the response begins. A pause after the start is outside its reach. Guzzle's `'read_timeout'` option, set alongside it, is what limits a mid-stream stall. For a single streaming request, the options passed in `requestOptions:` can be:

```php
use GuzzleHttp\Client as GuzzleClient;

$requestOptions = [
    'streamingTransporter' => new GuzzleClient([
        'timeout' => 5.0,
        'stream' => true,
        'read_timeout' => 10.0,
    ]),
];
```

The error raised by a stalled read comes from the HTTP client and not from the SDK, so the tutoring backend's error handling needs to account for an error from Guzzle.